**Decision guide: choosing how to record a change through the Smartsheet connector**

The Claude marketplace listing for the Smartsheet connector claims that it removes manual data entry and repetitive updates, leaving users to focus on decisions while Claude deals with the details. In the listing's words, this is "AI that understands your Smartsheet data and can act on it." The connector's editing tools fall into four groups, and the right group depends on what is changing.

**Is the change to the entries in a sheet?** The row tools apply. New entries correspond to `add_rows`, revised entries to `update_rows`, and entries that should be removed to `delete_rows`.

**Is the change to the sheet's columns?** The existing columns are retrieved with `get_columns`. New ones come from `add_columns`, an existing one is altered with `update_column`, and one is removed with `delete_column`.

**Is the goal to leave or revise a remark?** Three comment tools cover this case: `add_comment` to write a comment, `update_comment` to revise it and `delete_comment` to remove it.

**Does the matter call for a discussion?** The connector offers four discussion tools. A new discussion is started with `create_discussion`. Existing ones are listed with `list_discussions` and retrieved individually with `get_discussion`, and `delete_discussion` removes one.

Each of the four groups includes a delete tool, so the connector can remove rows, columns, comments and discussions as well as add them.